**My colleague says MCP governance is meant for Anthropic staff only and that a few Core Maintainers handle everything. Is that right?**

That is not the design in SEP-2148, "MCP Contributor Ladder" (created 2026-01-15). The proposal notes that multiple organizations contribute to the Model Context Protocol, and says the project needs mechanisms to prevent organizational capture while welcoming participation from outside Anthropic.

It also addresses the bottleneck your colleague describes. Core Maintainers, who provide technical leadership and protocol stewardship, have limited bandwidth. The ladder therefore delegates authority to Maintainers and to the Leads of Working Groups and Interest Groups, using clear scope definitions, so that the project can scale. SEP-2148 has Final status, so it shows the design as accepted and omits later changes.